**`OTEL_METRICS_EXPORTER` or `OTEL_LOGS_EXPORTER` alone over OTLP gRPC**

`OTEL_METRICS_EXPORTER=otlp`, set without a logs exporter, makes Claude Code export metrics only over OTLP, the OpenTelemetry protocol. This configuration uses gRPC and a local collector:

```bash
export CLAUDE_CODE_ENABLE_TELEMETRY=1
export OTEL_METRICS_EXPORTER=otlp
export OTEL_EXPORTER_OTLP_PROTOCOL=grpc
export OTEL_EXPORTER_OTLP_ENDPOINT=http://localhost:4317
```

Replacing the second line with `export OTEL_LOGS_EXPORTER=otlp` exports events and logs only, without metrics. Terminal sessions that get their collector from the **OTLP endpoint** field in the Enterprise Admin Console don't follow the endpoint or protocol variables.